A junior associate has charted every claim in a complaint against her client and wonders what to do with the client's own reasons for defeating the suit, such as lateness or a signed release. These are affirmative defenses, and the claim-chart skill's element templates, in the litigation-legal plugin of Anthropic's claude-for-legal repository, address them directly. The templates state that defenses have their own elements, which the party raising the defense generally must prove. For that reason they direct that defenses be mapped the same way as causes of action: elements, evidence and a gap list. For each defense the associate therefore writes down its elements, matches the available evidence to each one, and lists what is still missing. The library includes selected baseline defenses, among them statute of limitations, laches, waiver and release.